A board member reading about an AI assistant for people with epilepsy asks how an organization handling sensitive health information can let AI into more of its work. Anthropic put that question to David-Alexandre Jost, Chief Technology and Innovations Officer of the Epilepsy Foundation, which runs the Claude-powered assistant Sage. Jost traced the answer to why the Foundation built its foundation on AWS in the first place. He said it created an environment that can comply with HIPAA and other requirements. In that environment, the Foundation decides what personal or health information gets shared and what does not, how it is stored, and whether developers or researchers can access it. For Jost it comes down to governance: the Foundation knows how to store the information and how to share it based on the policies it has set.